**The `build-mcp-app` payload strategy**

The payload-budgeting reference in Anthropic's `build-mcp-app` skill (mcp-server-dev plugin) advises an MCP app server to cap its own tool-result payload at about 130KB and to degrade in a fixed order. First, ship full rows whenever `JSON.stringify(rows).length` is under the cap. Second, prune columns down to those the widget's rendering spec actually references. Third, and only as a last resort, truncate rows. The self-imposed limit sits below the roughly 150,000 characters at which claude.ai and Claude Desktop truncate tool-result text.